A job board's test file looks inconsistent to a new engineer. Under `expected`, one case says only "engineering", another holds a full job ad, and a third lists things a reply should cover. All three test features built on Claude.

The file follows the `/claude-api build-eval` workflow, where the content of `expected` depends on how a case is graded. The category case uses a programmatic check, code that tests the output, so `expected` is the literal target value. The ad-rewriting case uses pairwise comparison, in which a judge model picks between two outputs, so `expected` is the baseline response being compared against. The applicant-reply case uses a model-graded pointwise rubric, where a second Claude call scores one output, and there `expected` might be rubric text written for that case, which the judge reads.